The owner of a pet supply store wants to know each month which items earn the most, and he plans to upload his sales export. He isn't sure the file includes what each item cost him.

The report-builder skill in Anthropic's Small Business plugin has a sample spec, or saved report definition, named "Monthly product profitability" for this kind of request. It calculates gross margin from COGS, the cost of goods sold:

```
Gross margin  =  (revenue - COGS) / revenue       [uploaded sales CSV]

Notes:        COGS column must be present in the export. If absent, report
              revenue and units only and say margin is unavailable.
```

The margin therefore depends on a COGS column being in the export. If his file lacks that column, the report shows revenue and units only and says that margin is unavailable.